Can one workspace on Claude Platform be granted more capacity than its organization has? No: settings at the workspace level can keep a workspace under the organization's limits but have no power to lift them. What they offer is protection against overuse and a fair distribution of resources, for instance holding a development workspace to a smaller share. These settings are the per-workspace spend limits and rate limits, together called workspace limits.